Priya has been asked to put Zoom meetings inside her company's Electron desktop app, and before she writes anything she wants to know how the code will be shaped. Will she call a method and simply read what it returns, or is something else going on?

The Zoom plugin, a partner-built Claude plugin in Anthropic's knowledge-work-plugins GitHub repository, answers this in its Meeting SDK Electron architecture guide. The guide describes the Zoom Meeting SDK Electron wrapper as following a service + controller + event callback model. There is a meeting service, there are controllers for individual features such as audio or chat, and outcomes arrive through event callbacks, which are functions the app registers in advance.

For Priya, this means planning her code around obtaining a service or controller, registering callbacks, invoking asynchronous actions, and handling the results and error codes that the callbacks deliver.